Reading a million cached tokens for $0.30 costs one tenth of the $3 charged for a million base input tokens on the same model. Writing them to the cache costs $3.75 per million for the 5-minute cache or $6 per million for the 1-hour cache. These figures are the prompt caching rates for Claude Sonnet 4.6, and cache read pricing varies among Claude models.